**I'm planning a single-page app with no server, just JavaScript in the browser talking to the Claude API. My company has zero data retention. Will that design work?**

It won't. When an organization has a zero data retention (ZDR) arrangement, the Claude API rejects its cross-origin (CORS) requests, which are the requests that a web page's code makes to a different origin such as `api.anthropic.com`. Direct calls from the browser are therefore unavailable to you.

Add a back end to the design. The browser sends its request to your own server, that server calls the Claude API, and the result goes back to the page from there.